**Q: I'm new here and I'm a member of our Workspace in the Claude Console. I can see a data retention option, but I can't change it. Is something broken?**

Nothing is broken; this comes down to your role. In a Claude API organization that uses zero data retention, only an Admin, Owner, or Primary Owner of the organization can change a Workspace's data retention setting. Workspace members with any other role can view the setting but can't edit it.

If your Workspace needs 30-day retention, for instance to use a Covered Model like Claude Fable 5.1, ask someone holding one of those three roles to make the change on the **Data retention** page (platform.claude.com/settings/privacy).